Comparing `betaZodTool()` with `betaTool()` shows a trade between a dependency and runtime checking. Both belong to the Anthropic TypeScript SDK and define type-safe tools for the beta tool runner, which executes tools that Claude calls. `betaZodTool()` is the recommended one: it adds Zod validation and requires Zod 3.25.0 or higher. `betaTool()` works from JSON Schema and needs no Zod, but the input Claude generates is not validated at runtime. When such a tool needs validation, it has to be performed inside the `run` function.